**Mixed Java and Node stack: how do I tell which Claude packages are Apache 2.0?**

*Backend in Java, tooling in TypeScript with a couple of the cloud platform packages.*

The two languages work differently. In Java, the move from MIT to the Apache License, Version 2.0 covers every `com.anthropic` artifact, starting with the release for API version `2026-10-21`.

In TypeScript, check each package's own version. The core `@anthropic-ai/sdk` changes at 1.0.0, and each platform package changes license in its own 1.0.0 release:

- `@anthropic-ai/bedrock-sdk`
- `@anthropic-ai/vertex-sdk`
- `@anthropic-ai/foundry-sdk`
- `@anthropic-ai/aws-sdk`
- `@anthropic-ai/google-cloud-sdk`

Earlier versions in both languages stay under the MIT License. The license change itself calls for no code edits.